Token counts that climb between two reads of a Claude Managed Agents dream are expected while its pipeline is processing, because `usage` is updated as the work moves forward. The `status` for that stage is `running`. Before it comes the stage in which creation has succeeded and the job is queued, reported as `pending`. Dreams are in research preview on the Claude API; each one reviews an existing memory store together with earlier session transcripts and writes a cleaned-up store as its output.